One `actor` object on an Anthropic Compliance API Security posture activity spreads over several objects in Open Cybersecurity Schema Framework (OCSF) 1.6.0, provided its type is `user_actor`. Identity stays together: `actor.user_id` becomes `actor.user.uid`, and `actor.email_address` becomes `actor.user.email_addr`. Connection details move out: `actor.ip_address` becomes `src_endpoint.ip`, and `actor.user_agent` becomes `http_request.user_agent`. OCSF carries `actor` in a profile, meaning an optional attribute set, so add that profile's name to `metadata.profiles`: `host`.